`CLAUDE_CODE_DISABLE_AGENT_VIEW` is a Claude Code environment variable that turns off background agents and agent view when it is set to `1`. The shutdown covers the `claude agents` command, the `--bg` flag, the `/background` command, and the on-demand supervisor. Its effect is the same as that of the `disableAgentView` setting. On macOS, Linux, or WSL, export it before launching Claude Code:

```bash
export CLAUDE_CODE_DISABLE_AGENT_VIEW=1
claude
```